A podcast studio's tool shows episode notes as Claude writes them. To save the result, the developer glues text fragments into a string and estimates token usage from its length.

The Claude TypeScript SDK assembles the whole message itself. Create the stream with `client.messages.stream()`, process events with `for await`, then await `stream.finalMessage()`. It returns the complete `Anthropic.Message`, with real usage figures such as `usage.output_tokens`.

```typescript
const stream = client.messages.stream({
  model: "claude-opus-5-6",
  max_tokens: 64000,
  messages: [{ role: "user", content: "Write show notes for episode 12" }],
});

for await (const event of stream) {
  if (event.type === "content_block_delta" && event.delta.type === "text_delta") {
    process.stdout.write(event.delta.text);
  }
}

const finalMessage = await stream.finalMessage();
console.log(`Tokens used: ${finalMessage.usage.output_tokens}`);
```

Wrapping `.on()` events in `new Promise()` is unnecessary, because `finalMessage()` handles completion, error and abort states internally.